**`agent_id` on subagent messages**

`agent_id` is a field that version 0.3.292 of the TypeScript Claude Agent SDK added to the `assistant` and `user` messages that a subagent produces. Its value equals the `task_id` found on the task events of the same subagent. The value is stable across resumption, so a resumed subagent keeps the `agent_id` that it had before.